A site reliability engineer runs Claude Code on a Mac in a terminal app that is neither the built-in Terminal nor iTerm2. She wants to speak her incident notes as prompts, but the app is missing from System Settings → Privacy & Security → Microphone. She has been guessing at its identifier for the reset command.

Guessing is unnecessary. Claude Code voice dictation gets a fresh macOS permission prompt once the terminal's microphone permission is reset, and macOS can report the bundle identifier that the reset needs. She looks it up, putting her terminal's name in place of `AppName`, and passes the result in place of `<bundle-id>`:

```
osascript -e 'id of app "AppName"'
tccutil reset Microphone <bundle-id>
```

She keeps the identifier in the command, since the reset without one revokes microphone access from every app. Afterwards she quits with Cmd+Q, relaunches, and runs `/voice` in Claude Code.